**`{ ...message, content: blocks }` on a message of any role**

This spread pattern copies a Claude message and swaps in new content blocks. In the Anthropic TypeScript SDK v1, `MessageParam` is a union and the system type accepts narrower content, so the role must be tested first:

```typescript
// Before
const copy: Anthropic.MessageParam = { ...message, content: blocks };

// After
const copy: Anthropic.MessageParam =
  message.role === "system" ? message : { ...message, content: blocks };
```

Adding blocks, or reading the beta fields `clear_at` and `output_config`, needs the same test.